`multiagent.coordinator.agents` is a read-only attribute list in the `anthropic_beta_agent` data source of the Anthropic Terraform provider, which reads a Claude Managed Agents agent. It lists the agents that the coordinator may spawn as session threads, and each of them is resolved to a specific version. Every entry has two nested attributes, `advisor` and `agent`.

```hcl
output "coordinator_agents" {
  value = data.anthropic_beta_agent.example.multiagent.coordinator.agents
}
```